**What does the first request of a message thread look like in Python? And is restarting a dead thread a different call?**

It is the same call. With message threads (beta) on the Claude Messages API, a create request starts a thread, and a replay of a thread that can't be continued is just another create. Both carry the full conversation, including the system prompt:

```python
reply = client.beta.messages.create(
    model="claude-opus-5-6", max_tokens=16000, cache_control={"type": "ephemeral"},
    system=SYSTEM,
    messages=history + new_messages,
    thread={"type": "create"},
    betas=["message-threads-2026-08-12"],
)
```

Here `SYSTEM` is your system prompt, `history` is your own list of earlier turns (empty on the first turn), and `new_messages` holds this turn's input. The API stores the conversation, with Claude's reply, under `reply.id`.